An image whose base64-encoded form comes to 6 MB is over the per-image limit when Claude is reached through Amazon Bedrock or Amazon Bedrock (bedrock-runtime), because the cap there is 5 MB (base64-encoded). Switching to a URL or a Files API `file_id` is not a way around it, since these two platforms accept base64 sources alone. A lower total request size also applies. These are the Amazon Bedrock conditions on Claude's vision feature.